TLS inspection by a network forward proxy doesn't expose MCP requests or MCP responses in a Claude Enterprise MCP tunnel. Those messages move inside the inspected connection, but they are wrapped in a second TLS session whose two ends are Anthropic and `mcp-proxy`, the tunnel stack's own proxy. Inspection does expose tunnel tokens: any setup token, plus the connect token when all connections are inspected.